**Two outputs, two calls: telling Claude which belongs to which**

One Claude Messages API response can request the weather for two cities, so each output needs a pointer to the call it answers. Every `tool_use` block has a unique `id`, and you copy that value into the block that reports the output. If the `id` was `toolu_01A09q90qw90lq917835lq9` and the tool produced a temperature, you send `{"type": "tool_result", "tool_use_id": "toolu_01A09q90qw90lq917835lq9", "content": "15 degrees"}` in a `user` message. The pointer is the `tool_use_id` field, and the block is a `tool_result`.